**Q: Does Claude Fable 5.2 come with any data retention conditions of its own, or is that never model-specific?**

It can be model-specific, and Claude Fable 5.2 (`claude-fable-5-2`) is a case where it is. The model requires 30-day data retention. It also isn't available under legacy zero data retention, which is abbreviated Legacy ZDR.

One exception exists: Anthropic can expressly authorize the use of Claude Fable 5.2 under Legacy ZDR. Unless Anthropic has given that express authorization, being on Legacy ZDR doesn't get you the model on those terms. For planning purposes, treat 30 days as the retention period that comes with Claude Fable 5.2.